`ANTHROPIC_IDENTITY_TOKEN_FILE` gives the Anthropic SDKs and the `ant` CLI the path to a CI job's JWT; `ANTHROPIC_IDENTITY_TOKEN` is the alternative variable. Alongside it, the job names its `org:admin` federation rule, its organization UUID and, optionally, the service account that the rule targets. With these set, a client constructed with no arguments exchanges the JWT for Admin API access by itself and refreshes before expiry.

```bash
export ANTHROPIC_FEDERATION_RULE_ID=fdrl_...
export ANTHROPIC_ORGANIZATION_ID=<org-uuid>
export ANTHROPIC_SERVICE_ACCOUNT_ID=svac_...   # optional
export ANTHROPIC_IDENTITY_TOKEN_FILE=/path/to/jwt
```